Comparing schemas between DEV and PROD, finding the most expensive SQL statements, or exporting a table to CSV can each start as an ordinary sentence addressed to Claude. Other sample requests ask Claude to list a HANA database's tables, profile a table's data quality, list user privileges and run a security audit, check system health and memory usage, or generate a CDS entity definition for a table. These examples appear in the marketplace listing for SAP HANA CLI, a Claude Code plugin, and they apply once the SAP HANA connection has been configured.